**Q: I'm new to building agents with Claude. My instinct is to give the model everything I've got and let it sort things out. Is more context always better?**

No. Anthropic's engineering blog on effective context engineering for AI agents frames context as a resource problem. Context is finite, and it has diminishing marginal returns, so each additional token tends to contribute less than the ones before it. The core discipline the blog describes is finding the smallest set of high-signal tokens that maximize the likelihood of the outcome you want. In practice the question shifts from "what could I include?" to "what does the agent need for this result?" Compaction, tool-result clearing, memory, subagents and programmatic tool calling are all levers for working toward that smaller set.